# Decision guide: where access rules live when Claude works with websites and desktops

Before Claude touches a site or an application, decide where the automation runs, because that determines where access is configured. The options below reflect changes from October 7, 2026.

**Your own browser or desktop automation.** Python SDK 1.12.0 and TypeScript SDK 0.132.0 added beta classes for the browser use tool and the computer use tool. You subclass one and implement a method per tool. The SDK drives the tool loop, calls your approval callback, and runs the URL and file policies that you set for the browser. Pick this route when the task needs automation that you operate.

**A Claude Managed Agents cloud environment.** The agent reaches the web through `web_search` and `web_fetch`. Under `limited` networking, the environment's `allowed_hosts` list began to apply to both tools. Listing a host lets the tools reach it and also opens it to the sandbox. `allow_package_managers` and `allow_mcp_servers` add no hosts for them. With `unrestricted` networking or a self-hosted environment, the environment does not limit the two tools.

**Model and platform check for computer use.** Claude Haiku 5.5 launched that day on the Claude API, Claude in Amazon Bedrock, Claude Platform on AWS, Claude Models on Google Cloud (Google managed), and Claude in Microsoft Foundry. It answers `computer_20250124` with a 400 error, and the replacement depends on the platform:

| Platform | Use with Claude Haiku 5.5 |
|---|---|
| Claude API | `computer_toolset_20260801` toolset |
| Google Cloud | `computer_toolset_20260801` toolset |
| Amazon Bedrock | `computer_20251124` |